Video editors sit beside a Claude Fable 5.1 agent as it reorganizes project bins and renames clips, ready to step in. The client already displays progress updates and the prompt contains nothing that silences the model, but editors still want more commentary.

Human-in-the-loop work like this, or pair programming, calls for a short system prompt line stating when the model should write user-facing text and what each update should contain:

```text
Before you start, say in a line what you're about to do; brief updates while you work help the user follow along. Close with a short recap that stands on its own — what you found, what you did, and what's next — so a reader who only sees the last message has the full picture.
```

The line covers the start, the middle and the end of a task. An editor returning from a break can read just the recap.